**A message history that ends too early**

Sasha, a platform engineer, pulls the messages of an extremely long Claude Code session to study how an automation ran. The history stops well before the work finished, although every page was fetched.

Sasha should check `truncated` on the session, a boolean that the Claude Compliance API returns from `GET /v1/compliance/apps/sessions/local`. Its default is false, and it stays false for every session within the bound of 100,000 inference calls, the most that the service can return for one session. It is true when a session has more calls than that.

For a truncated session, the messages endpoint returns only the earliest calls, up to 100,000, and ends before the session does. The `updated_at` timestamp is then a lower bound on the latest call and can differ between the list and retrieve endpoints. Sasha's report should mark such histories as partial.